**The `session_id` field in Claude Code's JSON output**

`session_id` is a field in the JSON that Claude Code prints when you run it non-interactively with `claude -p --output-format json`. Its value identifies the conversation that the call belongs to. Give that value to the `--resume` flag on a later call and Claude Code continues the same conversation. This command prints the field:

```bash
claude -p "Start a review" --output-format json | jq -r '.session_id'
```